Front-loading what you know is a prompting tip for learning with Claude Opus 5.5. The more clearly you describe where your understanding is solid, the faster Claude can locate where it breaks, so effort belongs in describing your starting point rather than hunting for perfect phrasing. "I understand basic probability but I can't follow base rate arguments" is a sharper starting point than "I don't understand statistics." The misconception usually lies in the gap between what clicks and what doesn't.